**Timeline: how Chronograph adopted Claude Enterprise**

Anthropic's case study of Chronograph, a portfolio monitoring and analytics platform for institutional private equity investors, describes the adoption in the stages below.

**Starting point.** Engineering capacity was limited and product priorities competed with one another. HubSpot, Notion, Linear and internal databases each held valuable business data, but teams couldn't efficiently get insights across them. Before client calls, customer success staff searched several systems by hand. Lead generation took sales representatives dozens of hours every week, and long specification documents slowed development cycles.

**Selection.** After evaluating alternative platforms, Chronograph chose Claude Enterprise. The team named three key factors: Anthropic's commitment to AI safety, which aligned with the strict security requirements of financial services; Claude's reliability for mission-critical applications; and the ability of the Model Context Protocol (MCP) to connect multiple business systems.

**Month one of a structured two-month rollout.** Chronograph set up knowledge-sharing systems. These were searchable databases of successful prompts, Projects and Artifacts, two Claude features that the company uses for collaboration and for rapid prototyping respectively.

**Month two.** The company launched "AI Salons," sessions in which colleagues demonstrate real-world applications of Claude to one another. The case study says that these accelerated adoption across teams.

**Reported result.** Every one of Chronograph's 150+ team members adopted Claude, a 100% adoption rate, and 80% were active on a daily basis, according to the case study.